**Budgeting for a top row that keeps failing**

A cheap first run does not guarantee cheap follow-ups. An eval-driven Claude cost search opens on the top tier at low effort, the least expensive cell of that tier, yet a miss sends it to higher effort on the same tier, where cost rises. Nothing bounds those moves, because no passing configuration has yet set a cost to beat. The staircase walk accepts this exposure in exchange for learning whether the eval is within the models' capability, and calls it the regime probe's price.